**How to find the questions your team asks AI again and again**

When every person on a team uses AI alone, a setup known as single-player AI, several of them may put the same question to their own AI. Repeat answers pile up, and those answers can differ from one another. One shared AI agent could instead answer the question once, in a place where everyone can see it.

The exercise below, called "Find your team's repeats," comes from "Why multiplayer AI matters," a lesson in the Claude Academy course "Building effective human-agent teams." That lesson covers how work changes in the move from single-player to multiplayer AI, where humans and agents share one space, and which team norms help multiplayer agents support a team well.

1. Write down three questions that your team asks most weeks.
2. Paste them into the prompt below and fill in your team size.
3. Keep the answer, because the course asks you to save it for its last lesson.

```text
I lead a team of [number] people and today we each use AI on our own. Here are three questions that come up on our team most weeks: [paste your list].

For each one, ask me who else on the team probably asks it too, then describe what goes wrong when our answers differ. Finally, say what would change if one shared AI agent like you answered it once where everyone could see it. Keep it to a short table.
```

The prompt covers three things for each question: who else is likely asking it, what breaks when the answers disagree, and what a single visible answer from a shared agent would change.